`lb` is the word to append to the server start command when a Docker Compose stack for self-hosted Claude Managed Agents uses `docker-compose.scale.yml`. During a database restore you start only the old server's service, not the sandboxes:

```bash
docker compose up --build -d cma-server
```

Adding `lb` to the end of that command starts the load balancer along with the server:

```bash
docker compose up --build -d cma-server lb
```

An old release earlier than 0.16.0 uses its earlier service and command names.